**Q: When I resume an old Claude Code session, does it only bring back the chat text? And what if the conversation had been compacted?**

More than the text returns. When Claude Code loads a conversation from its transcript, the local file where the session is saved, it restores the messages, the tool calls, and their results.

A compacted session, one in which part of the conversation was summarized, continues from three pieces: the last compaction's summary, the messages that this compaction left unsummarized, and every message since. So in a session compacted several times, the most recent summary is the one Claude works from, together with the messages that summary didn't absorb.